On her first day with a wedding-planning chatbot, a new hire sends one test message, sees that no tokens were read from the cache and that the comparison field is empty, and starts writing a bug report.

Nothing is broken. The bot uses cache diagnostics on the Claude Messages API, which compares each request with an earlier response named in `previous_message_id`. An opening turn has no predecessor, so it opts in like this:

```json
"diagnostics": {"previous_message_id": null}
```

With that value, the response's `diagnostics` field is always `null`. `usage.cache_read_input_tokens` is normally zero as well, because the first turn writes the prompt cache instead of reading it. No troubleshooting is needed. The useful test is a second message that passes the first response's `id` as `previous_message_id`, since only then is there something to compare.